Farah administers workstations running Ubuntu 26.04. She has just written `/etc/apparmor.d/bwrap` so that Claude's shell commands can be confined, and she notices a similarly named file that Ubuntu itself ships in the same directory.

That file needs attention. When an AppArmor profile for bubblewrap is added to get Claude Code's Bash sandboxing running, Ubuntu's own `/etc/apparmor.d/bwrap-userns-restrict` profile can override it. The profile exists on Ubuntu 26.04, and wherever it exists it should be disabled as well:

```bash
sudo ln -s /etc/apparmor.d/bwrap-userns-restrict /etc/apparmor.d/disable/
```

Next, Farah runs `sudo systemctl reload apparmor` to load her profile and restarts Claude Code. For as long as her added profile stays installed, programs other than Claude Code can also use bubblewrap to get around Ubuntu's security restriction on user namespaces.